Legacy ZDR is the zero data retention arrangement that the separate-workspace procedure in the Claude Console is written for. Under that procedure, an eligible platform that offers zero data retention on Covered Models to its customers splits its traffic across workspaces. Enterprise Frontier Safeguards (EFS) is not covered by these steps. A platform that needs to set up EFS should follow Anthropic's developer docs, which describe that setup.